**Q: I set up the Claude SDK's fallback middleware with my backup models, but refusals come straight back to my code and nothing gets retried. I'm making ordinary Messages calls, not beta ones. What did I miss?**

The namespace is the problem. Client-side fallback, the beta middleware on Claude Platform that retries a refused request on your listed models, acts only on calls to the beta Messages method. Anything you call outside the beta namespace passes through the middleware untouched, so a refusal on such a call is never retried.

Switch those calls to the beta method, such as this one:

```
client.beta.messages.create
```

If retries still don't happen after the change, make sure that your fallback list has entries, since an empty list disables the middleware too.